**I set `limit=5` with `group_type=model_group` on the rate limits list. For the following batch, do I send `page=2`?**

The `page` parameter takes a cursor, not a page number. In Claude Platform's Rate Limits API, when `limit` cuts an organization or workspace list response short, the `next_page` field contains that cursor. Send its value as `page`, and repeat the same filters, which in your case means keeping `group_type=model_group` on every call.

The loop for a hand-written client is:

1. Request the list with your filters and `limit=5`.
2. Process the entries in `data`.
3. If `next_page` holds a cursor, request again with `page` set to it; if it is `null`, stop.

Stopping after the first response can miss entries. In the Python SDK, iterating over `client.organization.rate_limits.list(...)` fetches further pages for you.